An internal-tools lead at a consultancy wants colleagues to use a browser research analyst that so far runs only on his machine, with each person seeing their own chats. The app is Anthropic's Chat SDK × Claude Managed Agents quickstart (`managed-agents/chat-sdk` in `anthropics/claude-quickstarts`), whose demo treats every visitor as the same `local` user. Its `skill.md` names two changes to make before exposing it beyond `localhost`.

First, replace `getUser` in `src/bot.ts`, the function that supplies identity, with a real session lookup such as NextAuth, Clerk or a session cookie.

Second, scope the session routes to the resolved user. One suggested way is to write the user ID into the Managed Agents session's `metadata` at create time, then filter on it in `listSessions` and in `ownedSession`, the check that gates routes taking a conversation ID from a client.